**How to Check a Chart Before Sharing It**

The data-visualization skill in Anthropic's Data Analyst plugin (repository anthropics/knowledge-work-plugins) gives Claude a six-item accessibility checklist to run before a visualization is shared. The plugin is designed primarily for Cowork, Anthropic's agentic desktop application, and also works in Claude Code. The steps below follow the checklist in order.

1. Confirm that the chart works without color, with patterns, labels or line styles differentiating the series.
2. Check that the text is readable at standard zoom level. The skill's size floor supports this step: labels should be at least 10pt and titles at least 12pt.
3. Read the title and make sure that it describes the insight, not just the data. Elsewhere the skill illustrates the difference by preferring "Revenue grew 23% YoY" to "Revenue by Month".
4. Verify that the axes are labeled with units.
5. Look at the legend, which should be clear and positioned so that it does not obscure data.
6. Make sure that the data source and the date range are noted.

Readers who use screen readers, software that reads content aloud, are served by a separate set of three instructions in the skill. Claude is told to include alt text, the written description attached to an image, and that text should describe the chart's key finding. A data table alternative should appear alongside the visualization. Titles and labels should be semantic, meaning that they state what the content is. The alt text and the title share an aim, since both are meant to carry the finding itself.